"State of MCP Community" and "Ways to contribute beyond code" are two planned publications of the Model Context Protocol (MCP) Governance Working Group. The first work item covers setting a cadence for the posts and publishing the first one. The second is a page. The group's charter lists both with the status Planning, a shared target date of 2027-05-31, and a champion still to be determined.